**A newly deployed proxy setting has not taken effect**

A copy of Claude Desktop on 3P that was already running when a pinned proxy arrived through MDM does not pick up the change while it stays open. Quitting the app and opening it again applies the setting. The reason is that Claude Desktop (version 1.44121.1 or later, the releases that support pinning) looks at the proxy keys a single time, during launch, and this holds for both `egressProxyUrl` and `egressProxyPacUrl`.